**Choosing a short name for Claude Code's transcript directory**

Some hosts run Claude Code with a separate config directory for every session. A host set up that way may want the per-project transcript directory to carry a short name of its own choosing. Claude Code has supported this since version 2.1.234, released on August 17, 2026, through an optional environment variable named `CLAUDE_CODE_PROJECT_DIR_NAME`.